The text `cannot be redeemed from a sandbox with restricted network access; retry without it`, found inside a 400 response, identifies one situation: a Messages API request attempted to redeem a fallback credit from a `limited` cloud sandbox in Claude Managed Agents (beta, header `managed-agents-2026-04-01`). Best-effort mode is the exception. In that mode the Claude API does not send this 400, and a retry with no appended assistant message runs at the normal price.